Investors who already work in AI tools, and who have customized those tools, can reach one provider's proprietary primary research directly from them. That is the purpose stated in the Claude Marketplace listing for the plugin from BWG Global Research. In BWG's words, the plugin is about "Giving investors direct access to our proprietary primary research" in the AI tools that those investors already use.